A computer science student named Rafael tried to remap keys in Claude Code and wrote plain words such as "submit" and "todos" as the targets in `~/.claude/keybindings.json`. He wasn't sure what the real names looked like.

Claude Code names its keybinding actions in a `namespace:action` format. Sending a message is `chat:submit`, and showing the task list is `app:toggleTodos`. The full two-part name is the value he maps a keystroke to.

Placement matters as well. Every binding block names a context, the part of the app where its bindings apply, and each context has its own specific set of available actions. `chat:submit` is available in `Chat`, the main chat input area, and `app:toggleTodos` in `Global`, which applies everywhere:

```json
{
  "bindings": [
    {
      "context": "Global",
      "bindings": { "meta+g": "app:toggleTodos" }
    }
  ]
}
```